**Q: Was the Claude.ai analysis tool limited to certain users when it came out? I assumed only some accounts got it.**

No, it was open to everyone on Claude.ai. When Anthropic launched the analysis tool on October 24, 2024, it stated that the feature was available for all Claude.ai users. The qualification concerned its status: the tool, which let Claude write and run JavaScript code to analyze data, shipped as a feature preview. Users switched that preview on themselves after logging into Claude.ai. So every Claude.ai user was eligible at launch, and the tool carried the feature preview label.